# Observing versus enforcing: two kinds of prefix-check run

The Claude API's prefix check tests whether the conversation preceding a replayed `thinking` block is unchanged. The `thinking-binding-controls-2026-08-01` beta supports two experiments that answer different questions.

| | Header-only run | Enforced run with `"drop_block"` |
|---|---|---|
| What you send | The beta header alone | The header plus `block_binding.prefix_mismatch_behavior` under `thinking` |
| On a failed check | Where the request gets no error, the failure is recorded as `thinking_mismatch_allowed` | The failing thinking is dropped and the request succeeds |
| Blocks dropped | None | Yes |
| Good for | Finding edits in production | Measuring what enforcement costs |

Write the field name exactly as shown; `block_binding.prefix_mismatch_behavior` is the only documented name.

**What the enforced run exposes.** Dropping invalidates the prompt cache from the first dropped block onward. Claude can use extra output tokens to work out reasoning it can no longer read, on every turn if something changes on every turn. Output quality and latency can also be affected. A header-only run shows none of this, which is why evals on your own workload should precede any reliance on `"drop_block"`.

**Inputs for a replayed run.** Take the capture at the HTTP layer, since one reconstructed from ORM or domain objects conceals re-serialization. Use a key belonging to the organization that produced the capture; otherwise blocks are dropped without diagnosis and reveal nothing about the harness.

**Reporting.** State how many conversations had a first break and at which turn. Per-request entry counts grow with conversation length because a stale block re-fails on each later request. Then fix one cause per diff and measure again, so each fix can be attributed and reverted alone.